A systems analyst drops last night's files into the export folder and finds that the production output file was ignored. His plant's software uses column names of its own.

`pulse_compute.py`, the engine behind the morning-plant-pulse skill in Anthropic's Claude for Manufacturing plugin, recognises files by header. A file it cannot place is listed in `context.files_not_used` with the reason, so he looks there first. The fix is `--manifest columns.json`, a flag meant only for a plant whose headers the engine does not recognise:

```json
{"roles": {"<file>": "output"}, "columns": {"output": {"qty_good": "<header>"}}}
```

`roles` says which kind of export a file is, and `columns` maps a field such as `qty_good` to the plant's header. Breakdown-diagnosis records follow their own rule. They are YAML or JSON and are read from `exports/diagnoses/` unless `--diagnoses` names another folder.